A school administrator tells a mentor that "teachers hate paperwork" and that she plans a company around it. The mentor asks how she would find out if she were wrong, and she has no reply.

Anthropic's Founder's Playbook addresses this gap. It tells founders in the Idea stage, the validation phase before building, to get specific before they get moving, which means turning an observation into a testable hypothesis. Its illustrative example starts with the observation "People struggle with expense reporting". The testable version reads: "Finance managers at mid-market companies spend four-plus hours a week reconciling submissions because their current tools don't integrate with their accounting software".

That version names who has the problem, what it costs them and why it happens, and each part can be checked. The administrator can rewrite her sentence the same way: which teachers, how much time, and what cause.